Agent-owned sessions drop out of a Compliance API remote session listing as soon as the request is filtered by user. The reason is that the filter compares against the session's owning user, and a session owned by an automated agent has none. A client that needs agent-owned remote sessions (Cowork sessions in Anthropic-managed cloud environments) leaves the filter off. On `GET /v1/compliance/apps/sessions/remote` this filter is `user_ids[]`, and a request that uses it supplies between 1 and 10 IDs.